**`mcp-proxy listening` in a Claude Enterprise MCP tunnel log**

`mcp-proxy listening` is the line to look for in the proxy's log after the containers of a Claude Enterprise MCP tunnel are recreated on Docker Compose. If it is absent, run `docker compose stop tunnel-client` so that the host takes no requests. Then correct the error and repeat the full recreate command, whose output includes the proxy's log:

```bash
docker compose stop tunnel-client &&
  docker compose up -d --force-recreate mcp-proxy tunnel-client &&
  sleep 5 && docker compose logs mcp-proxy
```